**Something odd happened in a session an hour ago. Can I get it reviewed today?**

*We have risk detection enabled on our self-hosted Claude Managed Agents server, and I'm not sure how often it looks at sessions.*

Yes. Open the console on your server and click **Run check** to start a risk detection check right away.

Left alone, checks run daily: the server sends each new or changed session, with the agent's setup, to Claude and gets findings back. **Run check** is for moments like yours, when you want results before the next daily run. Keep in mind that checks are billed to your organization, because the reviews are calls to Claude Haiku 5.5 through your inference provider.